An AI governance team that wants Anthropic's `ai-governance-legal` plugin to reflect its own practice needs a practice profile at `~/.claude/plugins/config/claude-for-legal/ai-governance-legal/CLAUDE.md`. That file is built from an interview with the team together with three inputs, namely a reference impact assessment, the key vendor AI agreements and the AI policy. The skill that conducts the interview and writes the file is `cold-start-interview`, published in the `claude-for-legal` repository on GitHub.